Samuel is an Owner on his software startup's Claude Team plan. He has already made the maximum discounted prepayment for the month, $3000 worth, and the balance is running low two weeks before a release. He worries that his engineers will be unable to keep working in Claude Code.

Reaching the monthly purchase cap for Claude usage bundles does not end access to usage credits. Bundles are discounted pre-purchases of usage credits, the credits that cover use beyond a plan's included limits. After the cap, the team can still use usage credits, but any additional usage is billed at standard usage credit rates without a discount.

Samuel should therefore plan the remaining weeks at undiscounted rates. The same rule holds for individual Pro, Max and Ultra subscribers, whose monthly cap is $2000 worth of bundles.